**One code change, stage by stage, as the lead's prompt lays it out**

Suppose a Claude Managed Agents (beta) session is led by an agent named Engineering lead on `claude-opus-5-6`. Its roster holds a Concurrency reviewer, a Test writer and `{"type": "self"}`. No orchestration code exists; the lead's `system` prompt prescribes the following order.

1. **Edit.** The lead makes the change itself.
2. **Fan out.** In parallel, it sends the changed paths and the invariants to three reviewer threads, and the module path and test command to the test writer. One rostered reviewer agent can be spawned many times. A thread is an agent's isolated conversation, so none of the four has seen the lead's history. They do share the container's filesystem, which is why every task must name the paths to read and to write.
3. **Collect.** Spawning returns at once, and the reports arrive in later turns. The lead merges the reviewers' findings and removes duplicates.
4. **Verify, then fix.** Each finding is checked against the code before the lead acts on it.
5. **Re-test.** The test writer runs the tests again.
6. **Summarize.** The final summary, like the design decisions along the way, stays with the lead.

Two variations branch off this path. If the change spans more files than three reviewers can cover, the prompt tells the lead to replace the three spawns with a workflow run, the mechanism for work with many pieces, which gives each file to a reviewer. That reviewer's ID appears in `workflows.predefined_agents` in the `multiagent_20261001` config. If the job contains an independent change, the `{"type": "self"}` entry in `subagents.predefined_agents` allows the lead to spawn a copy of itself to own it.